**Estimating the work: an order-lookup assistant in PHP on Microsoft Foundry**

A shop wants an assistant that uses Claude to look up orders through a tool and return results in a fixed structure. The codebase is PHP and the customer already runs on Microsoft Foundry. The estimate depends on which helpers the Anthropic PHP SDK really provides there.

**Item 1, agent framework.** The first draft assumed the Agent SDK. It is not available for PHP, so that line is struck.

**Item 2, tool use.** The PHP SDK does include a tool runner, in beta, at `$client->beta->messages->toolRunner()`. It is reached through `->beta`, and through at least SDK 1.22.0 `Foundry\Client` has no `->beta`. The estimate adds time for a manual tool loop, in which the shop's own code handles the tool calls.

**Item 3, structured output.** The SDK's helpers here are `StructuredOutputModel` classes. `Foundry\Client` does not take them through at least 1.22.0, so the team writes a raw schema.

**Item 4, connection.** This part is short. The constructor is private, so the client comes from a static method:

```php
use Anthropic\Foundry;

$client = Foundry\Client::fromEnvironment(
    baseUrl: 'https://<resource>.services.ai.azure.com/anthropic/v1',
);
```

Operations must set `ANTHROPIC_FOUNDRY_API_KEY`, which is where the key is read from, and the call needs `baseUrl` or `resource`.

**Alternative considered.** Someone proposed Amazon Bedrock to save items 2 and 3. It saves neither: the Bedrock `MantleClient` lacks `->beta` and `StructuredOutputModel` support over the same range of versions.